The maintainer of a small open-source charting library finds bug warnings arriving through her personal email, public issues and social media. Some look serious, others look machine-generated, and reporters have no idea where to write or what will happen next.

Anthropic advises open-source maintainers, in "Preparing your security program for AI-accelerated offense", to publish a `SECURITY.md` file stating who to contact and what to expect once they are contacted. Anthropic expects AI-assisted scanning to bring maintainers more vulnerability reports than before, some valuable and some automated noise. A clear intake process helps tell the two apart, and it signals to good-faith reporters that their effort will not be wasted. The maintainer adds a `SECURITY.md` to her project that names the contact and describes what a reporter can expect after getting in touch.